The QuickDesign skill, kept in the anthropics/claude-plugins-community GitHub repository, sets out two mandatory confirmation gates in its file `confirmation-rules.md`. Both apply to any paid generation pipeline. Gate 1 is a plan summary that Claude emits before any generation. Gate 2 is the user's approval of a banana edit, meaning an image edit made with Nano Banana, before that image feeds into Seedance reference-to-video (R2V). According to the skill, skipping either pause burns user credit and trust.